A computer going to sleep can change how Claude Code's automatic continue (v2.1.234 or later) ends its wait for a claude.ai usage limit to reset. Short sleeps, and sleeps that finish before the reset time, need no action: the task resumes on its own. A sleep longer than roughly 30 minutes that spans the reset is different, because Claude Code then waits for you to press `Enter`. You can recognize this state by the message `Your usage limit has reset`.